**Q: I want to turn the MCP tunnel client's `doctor` output into a pass/fail gate for our forward proxy rollout on Claude Enterprise. Should `SKIP` count as a failure?**

On the `path` lines, it shouldn't. Those lines begin with `SKIP` in a passing result, because the `auth` check is the one that tests the connection.

The `doctor` command shows how the tunnel client connects to Anthropic. Your gate should require two things for each of the two `relay.anthropic.com` hostnames:

- a `path` line that names the forward proxy
- an `auth` line that starts with `OK`

Both hostnames must meet both conditions. If either falls short, stop, fix the cause, and run `doctor` again. Keep the direct route to Anthropic open until the check passes.